Compared side by side, the `thinking.type` values `"disabled"` and `"between_tools"` in the Claude Messages API reach different distances into a turn. `"disabled"`, which Claude Haiku 5.5 accepts, covers all of it: Claude never thinks during the turn, and the response is limited to text and tool calls. `"between_tools"`, the value for Claude Sonnet 5.5, drops only the thinking at the start, and progress updates continue to arrive as thinking blocks. Both models require `high` effort or lower for these settings.